Long replies are tiring to read on a small screen, so Kwame wants shorter ones while he follows a coding session from his phone. He also has a custom style of his own, but it doesn't appear when he lists the styles there.

He is connected through Remote Control, which links the Claude mobile app or claude.ai/code to Claude Code on his computer. From v2.1.269, `/output-style` works from mobile and web. With a style name as the argument it selects that style, and with no argument it lists the styles:

```text
/output-style
/output-style concise
```

His custom style is missing because mobile and web can list and select only built-in styles. To use the custom one, he has to select it in the session itself.